A veterinary clinic chain keeps its appointment assistant's instructions in a spreadsheet, adding a dated row before every edit. The developer fears that saving a new system prompt will erase the old configuration.

Claude Managed Agents already handles this. An agent is the persistent object that holds the model, the system prompt and the tools, and it is immutable per version. An update that changes the agent leaves the existing version as it is and creates a new version.

In the Go SDK, where Managed Agents sits under the `client.Beta` namespace, a session can name one specific version:

```go
Agent: anthropic.BetaSessionNewParamsAgentUnion{
    OfBetaManagedAgentsAgent: &anthropic.BetaManagedAgentsAgentParams{
        ID:      agent.ID,
        Version: anthropic.Int(agent.Version),
    },
},
```

Go SDK 2.16.0 and earlier name that field `OfBetaManagedAgentsAgents`. The clinic can drop the spreadsheet, because each change becomes its own numbered version of the same agent.